# Decision guide: which key and which organization for Get Connector

Get Connector (`GET /v1/organizations/connectors/{connector_id}`) belongs to the Claude API's beta Connectors API for Claude Enterprise organizations. It reads one Connector, a remote MCP server that the organization has added. Two choices precede the call: the credential, and whether to send the `organization_id` query parameter.

## Choosing the credential

| Key | Scope | Condition |
|---|---|---|
| Admin API key | `read:connectors` | None stated beyond the scope |
| Admin API key | `read:org_audit` | None stated beyond the scope |
| Compliance Access Key | `read:compliance_org_data` | Accepted only while the Compliance API is enabled |

If the Compliance API is turned off, an Admin API key with one of its two scopes is the remaining option.

## Deciding on `organization_id`

**You want the organization that the key was created in.** Leave the parameter out, or pass that organization's own ID.

**You want a child organization of a parent.** Use a `read:org_audit` or `read:compliance_org_data` key that was created for all of the parent's linked organizations, and name the child in `organization_id`. A `read:connectors` key is not among the keys with this ability. A key outside that group that names a different organization receives a 404.

**Your key has no organization of its own.** The parameter is mandatory on each request.

## Formatting the value

Give either the organization's UUID or its ID with the `org_` prefix; a value in neither form is answered with a 400. A well-formed value still returns a 404 if the organization is not a child of the key's parent or does not have the Connectors API available.